**Q: Weird result: high effort scored lower than low effort on my Claude eval. Bug?**

Not necessarily. Along the effort axis, quality is only weakly monotone, so a higher setting doesn't always score higher on a given run. In one measured Claude model family, the high notch came in below low on single-run screens. The difference was a tie within the measured noise band of about ±6, and the high setting used 1.7× the tokens. This is why the model × effort staircase walk, a cost search across model tiers and effort levels on the Claude API, never relies on quality improving with effort. Compare your gap against your own eval's noise before reading anything into it.